**Q: Could the members of the National Domestic Workers Alliance actually veto AI? My understanding is that they have that power.**

A: That matches what Ai-jen Poo, Co-founder and President of the National Domestic Workers Alliance (NDWA), told Anthropic: "My bosses are all domestic workers, elected from our affiliates. If they say no AI, it's no AI." She explained that members of NDWA's worker councils are elected from the membership, so a person has to run in order to represent the broader group of workers. The board of directors is elected from the membership as well. Poo made these remarks while describing worker governance of Ask Aya, the AI support tool NDWA built on Claude.